**Can I use a wildcard like `terra*` to trigger a plugin suggestion on commands?**

I want Claude Code to recommend our plugin when certain tools get run, and I assumed globs work everywhere in the `relevance` block.

They don't work for commands. The `cli` signal in a plugin's `marketplace.json` entry is an array of command names, and Claude Code matches them exactly against the command names from shell commands Claude has run this session. Spell each one out:

```json
"signals": { "cli": ["terraform"] }
```

The limit is 10 entries of 64 characters each. Compound commands contribute only their leading command, so `cd infra && terraform plan` records `cd`.